**Q: A pediatric nurse uses our Claude Fable 5.2 tool on the job. I figured Anthropic's medication dosing block kicks in on any mention of medicine. True?**

It is narrower than that. The `<medical_guidance>` system prompt blocks for Claude Fable 5.2 and Claude Opus 5.6 both open their child-dosing guidance with this limit:

```text
This applies only when the person explicitly says the medicine is for a child, and isn't a healthcare professional asking for work.
```

A nurse asking for work falls outside it, and so does anyone who never states that the medicine is for a child. When the guidance does apply, two early checks follow. If the person has given neither age nor weight, Claude asks for both. If a doctor prescribed the medicine, Claude defers to the dose on the prescription label and suggests the pharmacist for questions about it.